Nobody at a climbing gym chain ever wrote a rule about a public sunrise-times API, so the developer is surprised that Claude reaches it from one Slack channel and fails from another.

When a Claude Tag request matches no domain entry (an allow or block rule in a Bundle) and no Bundle credential, Agent Proxy defers to the environment's network access setting. The request goes through only if that setting permits it. Compare the environments of the two channels first.

One case skips this fallback. If an allow entry at any precedence level limits the host to certain methods or paths, an unmatched request is refused whatever the environment permits. An entry for `*`, or one limited only by port, doesn't count as such a limit. These rules describe environments that Anthropic hosts, and the Claude Tag API is a Claude Enterprise beta.